**What raw file output gives up**

Returning a file's text exactly as stored is a permitted way to answer a `view` command from the text editor tool in the Claude Messages API (`text_editor_20250728`). The cost shows when Claude has to refer to positions. Examining one section of the file uses `view_range`, and placing new content at a precise location uses `insert_line`; both are expressed as line numbers. For these parameters to be used successfully, the essential ingredient is a line number prepended to each returned line, for example `16: def get_primes(limit):`.